Sorting the October 20, 2026 Claude Platform changes by beta status turns up two features with "hooks" in the name that moved in different directions. The Admin API's organization webhooks entered beta that day with the `webhooks-2026-10-07` header. The feature that exited beta, specifically for Claude Enterprise organizations, was inference hooks.